A developer building a travel-itinerary assistant on Claude Managed Agents sees a timeline in which the agent's work keeps going after the request that triggered it has finished. She suspects a clock problem.

The shape is expected in OpenTelemetry tracing for Managed Agents, which is available on all models on the Claude API, Claude Platform on AWS, and Claude Models on Google Cloud (Anthropic managed). A span is one step in a trace. A session gets one span for each Sessions API request and one `anthropic.session.turn` span for each agent turn.

When a request starts a turn, the turn span is a child of that request's span. The turn can run on after the request's server span ends. To see how long the agent worked on a traveler's message, she reads the `anthropic.session.turn` span under the `anthropic.sessions.events.send` server span.